Audit and compliance rights, flexibility on termination, the scope and mutuality of indemnification, and adjustments to a liability cap that stay within range all have a material effect on risk. Each still leaves room to negotiate, which separates them from deal breakers. The `/review-contract` skill, found in the Legal plugin of Anthropic's knowledge-work-plugins repository, groups them as Should-Haves (Strong Preferences), Tier 2 of its Negotiation Priority Framework.